**What do I need to add to my two-way Claude Code channel so I can approve tool calls from chat?**

You need permission relay, which takes three pieces in your channel server (channels are MCP servers that push events into a Claude Code session, and they are in research preview):

1. A `claude/channel/permission: {}` entry under `experimental` capabilities in the `Server` constructor.
2. A notification handler for `notifications/claude/channel/permission_request` that formats the prompt and sends it through your platform's API.
3. A check in your inbound message handler that spots `yes <id>` or `no <id>` and emits a `notifications/claude/channel/permission` verdict rather than passing the text to Claude.

Declare the capability only when your channel authenticates senders. Otherwise anyone able to reply through it could approve or deny tool use in your session.